**We use Claude Platform directly. Do we have to bring our own bucket for everything in Enterprise Frontier Safeguards, or can we skip it?**

You can't skip it entirely, but you don't need it for everything. On Claude Platform, Enterprise Frontier Safeguards (EFS, in beta) requires customer-owned storage, a bucket in your own cloud account, for Sealed Safety Data (the prompts, responses, and model reasoning encrypted in Anthropic's format). For Transcripts, which are readable copies of prompts and responses, and for Safety Cases, which your team reviews, using your bucket is optional. That choice is specific to Claude Platform: Claude Platform on AWS and Claude Models on Google Cloud (Anthropic managed) require your bucket for those too.